An owner who has no mail connector can still run an outreach sequence by hand. Claude is told to hand over drafts formatted for pasting into the owner's own email, to state that plainly with no apology, and to put a plain header showing the send day on every message. It also offers to track what went out if the owner tells it. The outreach-composer skill, one of the skills in Anthropic's Small Business plugin, calls this arrangement draft-only mode.